**Q: Multiple study interventions plus a placebo. How should they be written up in the NIH/FDA protocol template in Anthropic's Clinical Trial Protocol skill?**

Section 6.1 (Study Intervention(s) Administration) and Section 6.2 (Preparation/Handling/Storage/Accountability), with their subsections, should clearly differentiate between each product when a trial evaluates more than one study intervention. The placebo or control product should be addressed within each part of both sections. If the control is handled differently from the study intervention, state separately how each one is handled. If it is handled the same way, say so. The template acknowledges that some sections may not be relevant to a given trial; in that case, note them as not applicable.